**Keeping a Claude Code mod out of other mods' panes**

Filtering a `ui.render` hook on `{ component: 'Pane' }` is not enough to target one pane, because Claude Code runs that hook for every pane it draws, including panes that other mods opened. A mod, meaning a Claude Code plugin with hook code, recognizes its own pane by the `id` it passed to `$.ui.open`. With that `id` stored in a `PANE` constant, the JavaScript hook starts with a guard on `e.requestId`:

```javascript
if (e.requestId !== PANE) return next(e)
```